Samir copied a demo configuration into his market-research agent, which makes many web searches, and is unsure whether the numbers are fit for real traffic. The copied settings start clearing old tool output at 5,000 input tokens.

Those settings belong to `clear_tool_uses_20250919`, the Claude API context editing strategy that removes old tool results past a threshold. The Claude Cookbook memory tutorial (Python, for Claude Sonnet 4.6, dated May 22, 2025, with context management in beta) meant its 5,000-token trigger only as a low demo value and recommended triggers of 30-40k tokens in production. It suggested `clear_at_least` values such as 3000-5000 tokens when tool results are large, as with web search or code execution. Memory tool results, by contrast, are small, at about 50-150 tokens each.

Values in those ranges suit Samir's agent:

```python
{"type": "clear_tool_uses_20250919",
 "trigger": {"type": "input_tokens", "value": 35000},
 "keep": {"type": "tool_uses", "value": 5},
 "clear_at_least": {"type": "input_tokens", "value": 3000}}
```